**We're running Claude Managed Agents on Amazon Bedrock. I assume `anthropic_beta_agent` works there once I switch the platform setting?**

That assumption is wrong. For Managed Agents on Amazon Bedrock, the Anthropic Terraform provider (`anthropics/anthropic`, in beta) has separate resource types, and a Bedrock configuration should use only those:

- `anthropic_beta_bedrock_agent` is for agents.
- `anthropic_beta_bedrock_memory_store` is for memory stores.
- `anthropic_beta_bedrock_memory` is for memories.

In the provider block, set `platform = "bedrock"`, `aws_region` and `aws_account_id`, and leave out `organization_id`. Unset `AWS_BEARER_TOKEN_BEDROCK`, since the provider stops if it is set, and run Terraform as an IAM role, not an IAM user. Take the arguments for each Bedrock type from its own page on the Terraform Registry.